"Compliance API is not enabled for this organization" is the message of a 400 with type `invalid_request_error`. The key is valid, but the Compliance API is not enabled for the organization or parent organization that the key belongs to. Every endpoint responds this way until the API is enabled, and again if an administrator turns it off. Enable the API and resend. One exception applies: a linked Claude Console organization with Enterprise Frontier Safeguards keeps certain endpoints working while its parent organization's Compliance API is off.